Twenty-four hours is the recommended upper limit for how long an authorization server keeps a cached copy of client metadata that it fetched from a URL-formatted client_id. Within that limit, the server SHOULD cache the metadata and respect the HTTP headers returned with it. The guidance applies to OAuth Client ID Metadata Documents in the Model Context Protocol (MCP) and comes from SEP-991, created 2025-07-07. That proposal preserves the design as it was accepted and leaves out any later protocol changes.